# Handoff worksheet: values an Azure team passes to the Claude Console owner

When one group runs Azure and another administers the Anthropic organization, Workload Identity Federation for the Claude API depends on an accurate handoff. The workload presents a Microsoft Entra ID token, and Anthropic checks it against a federation rule, which lists the claims a token must carry.

| Value | Where the Azure team finds it | How it is used |
| --- | --- | --- |
| Tenant ID | Azure portal, **Microsoft Entra ID → Overview → Tenant ID** | Forms the issuer `https://login.microsoftonline.com/<TENANT_ID>/v2.0` and appears as `tid` |
| Object (principal) ID | The resource's **Identity** page; for a user-assigned identity, the managed identity's **Overview** page | Matched as `oid`, the default way to admit one managed identity |
| `<APP_ID>` | Client ID of the audience app registration | The rule's `audience`, which must equal the token's `aud` exactly |
| Token version | The `ver` claim of a decoded sample token | Expected to be `2.0` |

The Object (principal) ID is recorded after a system-assigned identity is turned on or a user-assigned one is attached. Matching `tid` is optional hardening, since the issuer URL ties tokens to the tenant already. The `azp` claim, the caller's client ID, admits all workloads that share an app registration; a managed identity has its own unique `azp`, so matching it equals matching `oid`.

A `ver` of `1.0` pauses the handoff. Reused registrations can emit v1.0 tokens, whose claim names and values differ; v2.0 tokens result from `requestedAccessTokenVersion` set to `2`.

The sheet also names who holds each permission: assigning managed identities (or configuring Entra Workload Identity on AKS) in the subscription, creating one app registration and service principal in the tenant, and creating service accounts, federation issuers and federation rules in the Claude Console.